Start, stop, errors and routes are the four endings on a set of debugging tools named `clone_debug_start`, `clone_debug_stop`, `clone_debug_errors` and `clone_debug_routes`. Beside them sit three snippet tools, ending in read, write and compare routes: `clone_snippet_read`, `clone_snippet_write` and `clone_snippet_compare_routes`. All seven appear in the tool list of a Claude marketplace plugin for creating interactive product demos, called Reprise.